**Q: We're cleaning up our Zoom Contact Center integration. Since Smart Embed v3 is where everything is heading, I figure any team can delete its code for the older embed behavior now. Agreed?**

Not for every team. The Zoom plugin's Contact Center versioning reference, in the partner-built folder of Anthropic's knowledge-work-plugins repository, does say that Smart Embed v3 is the forward path in the docs, so the first half of that belief holds. It also attaches a condition: if your account still has older embed behavior, maintain version-gated integration code, meaning code that takes a different path depending on the version in use. The decision depends on how your own account behaves, so check that before removing the older path.